**One Core Maintainer has agreed to back our MCP group. That's enough sponsorship, isn't it?**

One Core Maintainer falls short. SEP-2149, the Model Context Protocol proposal on group governance (created 2025-01-15, Final), requires a group and its leadership to be sponsored by at least two Core Maintainers or by one Lead Maintainer. Both titles are org-wide roles on the MCP Contributor Ladder. You would need either a second Core Maintainer or a single Lead Maintainer. The rule is the same for Working Groups and Interest Groups, and a group's charter can't override it. SEP-2149 is preserved as a historical record of the accepted design, so later changes aren't reflected there.